# Design note: commands and skills when packaging a team's shortcuts as a Claude Code plugin

**Situation.** A team has several Markdown files in `.claude/commands/` and wants to distribute them as a Claude Code plugin named `my-plugin`, along with a one-line repository summary and future additions.

**Existing files go to `commands/`.** A command is one Markdown file that the user runs by name. It is the older format, and the plugin's `commands/` folder is retained for files carried over from `.claude/commands/`.

**New work is written as skills.** Skills supersede commands. A skill, a `SKILL.md` file in its own directory under `skills/`, is run by name just as a command is, and its directory can hold supporting files too. For each skill, the team records in the frontmatter whether Claude, the user, or both may invoke it.

**The inline option was considered and declined.** The manifest, `.claude-plugin/plugin.json`, can define a command without any Markdown file:

```json
{
  "name": "my-plugin",
  "commands": {
    "about": {
      "content": "Summarize what this repository does in three sentences.",
      "description": "Summarize the repository"
    }
  }
}
```

Loading the plugin and typing `/my-plugin:about` would confirm that this worked. The `commands` key serves two purposes only: keeping command files somewhere other than `commands/`, and defining a short command inline as above. Its value can be a path, an array of paths, or an object mapping each command name to a `source` file or inline `content`. Setting it makes Claude Code read the key in place of scanning `commands/`, so the migrated files would have to be covered by the key as well. The team leaves the key unset and writes the summary as a skill.